Nothing fails when a request with no thinking-depth setting moves from `claude-opus-5-5` to `claude-fable-5-2`; only cost, latency and results differ. The cause is a default that rises from `medium` to `high`. To stay in control, name the level in each request, compare levels again on the application's evals, and measure cost and latency afresh. Inherited system prompts, skills and other instructions need checking too. The parameter behind the shift is `effort`.